A payments-reconciliation tool in Go imports `github.com/anthropics/anthropic-sdk-go` across many files. To route Claude calls through a Google Cloud project, a developer adds one import that has `/v2` in its path, and the build breaks.

Mixing the bare module path and the `/v2` path doesn't compile. Every import has to use a single path.

The project can stay on the bare path and still use Claude Models on Google Cloud (Anthropic managed), the Claude API that Anthropic operates behind Google credentials and billing. It needs v1.83.0 or later of the bare module, with the matching `googlecloud` import:

```bash
go get github.com/anthropics/anthropic-sdk-go
```

```go
import "github.com/anthropics/anthropic-sdk-go/googlecloud"

client, err := googlecloud.NewClient(ctx, googlecloud.ClientConfig{})
```

The alternative is to move all imports to `github.com/anthropics/anthropic-sdk-go/v2`. The `googlecloud` client is in beta on either path.